**bedrock-runtime: what supports effort? Is Mythos 5 in?**

Claude Mythos 5 is not. On Amazon Bedrock (bedrock-runtime), the effort parameter, which governs how many tokens Claude spends responding, is listed for the Messages API alone, with no Managed Agents entry. The supported models by family are:

- Fable: Claude Fable 5.2, Claude Fable 5.1, Claude Fable 5
- Mythos: Claude Mythos 5.2, Claude Mythos 5.1
- Opus: Claude Opus 5.6, Claude Opus 5.5, Claude Opus 5, Claude Opus 4.8, Claude Opus 4.7, Claude Opus 4.6, Claude Opus 4.5
- Sonnet: Claude Sonnet 5.6, Claude Sonnet 5.5, Claude Sonnet 5, Claude Sonnet 4.6
- Haiku: Claude Haiku 5.5

In the Messages API the field is `output_config.effort`.